**Briefing: Asana's At-Risk Renewal agent**

*As described in Anthropic's September 29, 2026 article on how Asana builds human-agent teams with Claude.*

**Background.** Josh Abdulla, Asana's Chief Customer Officer, used to produce a weekly briefing on at-risk renewals for the executive team. It drew on updates from customer success managers (CSMs), who flagged at-risk renewals and updated accounts as conditions changed. With thousands of customers worldwide, staying current was impossible unless a dedicated person synthesized the updates. That work was tedious, and the process was reactive. In the words of Chief Product Officer Arnab Bose, "Josh knew about problems when leaders told him, not when the data first showed it."

**What was built.** Asana's customer experience organization created an AI teammate (Asana's term for its agents) named At-Risk Renewal.

**Inputs.** The agent reads every at-risk renewal task in the global portfolio, including each CSM's updates, status notes and comments.

**Output.** It generates a structured daily digest with three buckets:

- positive momentum
- negative momentum
- recommended follow-ups

The global view comes first, followed by cuts by region.

**Distribution.** Each morning the digest is pushed automatically to the Chief Customer Officer, the Chief Revenue Officer and every regional customer success leader.

**How it improves.** The digest arrives in a shared space, so recipients can ask follow-up questions, for instance about the leading indicators behind a particular account's churn forecast. They can also coach the agent to remember things for its next run.

**Rationale.** "They could probably have Claude generate a report for themselves," Bose said. "But how do we get to the place where there's standardization of the report, there's a shared workspace, and it keeps getting better with every single run?"